An adjunct newly assigned to supervise a clinic will be reading a stack of interview write-ups each week, and she wants to know where to find things in them.

Summaries from the `/legal-clinic:client-intake` skill in Anthropic's claude-for-legal legal-clinic plugin follow one template, in this order:

1. Bottom line
2. Client's situation (in their words), the narrative before legal categorization
3. Legal issues identified, split into primary issues and cross-practice-area flags
4. Key facts, a table of fact, source and documentation
5. Conflict check
6. Triage
7. Deadlines to log
8. Jurisdictional notes
9. Supervision flags
10. Verification prompts for the student
11. What this summary does NOT do

To see which documents are still missing, she reads the Key facts table, where documentation is marked "have it" or "need it". Deadlines to log is omitted when an intake surfaced no deadline.